A ski resort keeps the definition of its lift-status assistant in version control, and a CI script pushes it after each approved change. One morning an engineer tweaked the assistant by hand while the script was running. The tweak vanished, and neither side logged an error.

This is how `agents.update()` in Claude Managed Agents behaves when the optional `version` field is omitted. The update applies unconditionally, the most recent write silently replaces any concurrent one, and neither caller gets an error.

For the script, omitting `version` is the fitting choice: it is a hand-rolled sync loop that owns the agent, and the checked-in definition is meant to be what gets applied. The hand edit is what falls outside that arrangement. Interactive callers should supply `version`, the recommended default, which returns a 409 when it doesn't match the agent's current version.